`Remote Control did not start: "Enable Remote Control?" got no answer.` is the Claude Code error for an unanswered first-run prompt. The command `claude remote-control`, which starts Remote Control in server mode, asks "Enable Remote Control?" the first time it runs. Inside a script or a service, standard input ends before a person can reply, so the server never starts. To clear it, open a terminal as the same user that the script or service runs as, run the command once, and answer `y`. Claude Code won't ask again.

```text
claude remote-control
```